**The Invalid Signature checklist for Zoom RTMS**

The Invalid Signature checklist in the Zoom Plugin for Claude's RTMS troubleshooting guide lists four things to verify when Zoom RTMS rejects a handshake signature, which is an HMAC-SHA256 of `clientId,meetingUuid,streamId`. First, the correct clientId is used, not the app name. Second, the correct clientSecret is used. Third, the message contains no extra spaces. Fourth, the digest is output as hex rather than base64.